**Q: So to keep an eye on a long Claude Science run, I have to install a dedicated client and sit at that same machine, right?**

No on both counts, now that Claude Science is part of Claude. According to Anthropic's December 15, 2026 announcement, Claude Science inside Claude requires no separate software installation. After you have completed setup, you can check in on a long-running analysis from a different computer or from the Claude mobile app. An hours-long job started at your desk can therefore be looked at from your phone once that initial setup is done.